A member of a language-exchange app writes in: please wipe the details you hold about me, but I want to keep practicing Spanish. The app calls the Claude API for each conversation and tags those calls with the member's identifier, so simply removing the record would leave a live customer pointing at nothing.

On Claude Platform that record is a user profile, identified by a `uprof_` ID. For an end customer who stays after an erasure request, you replace it in three steps. Create a new user profile, switch the member's requests to the new ID, and then delete the old profile with `DELETE /v1/user_profiles/{id}`.

One condition comes before these steps. If you offer that customer zero data retention (ZDR), check the special rules for replacing a user profile first. Also check whether the old profile is attached to a workspace before you switch IDs or delete.